To get a cold monochrome landing page, write down the details: silver-gray tones deepening to near-black, hex values, an angular sans-serif, generous margins, section order from hero to call to action, and hover transitions. A layout instruction can be this exact:

```text
Use 4px corner radius consistently across cards, buttons, inputs, and media frames.
```

This technique, specifying a concrete alternative, reliably replaces the warm cream house style of Claude Opus 4.8, since that model adheres closely to explicit specifications.